How much do you have to share with Anthropic about flagged activity under the Enterprise Frontier Safeguards beta? When responding to a Safety Case, the report of a potential policy violation, your team can leave out names, evidence and Transcripts. Details that you volunteer in the response are added to the Safety Case itself. A request for help from your Anthropic account team also works without a Transcript; the thing to quote is the Safety Case's ID.